A food-truck routing app keeps its own file of every event its agent has sent, hoping to rebuild the picture after a dropped connection. The file can only hold what arrived, so it has holes exactly where the connection failed.

Claude Managed Agents can return a session's full event history on request. In the TypeScript SDK, both calls needed for a reconnect sit under `client.beta.sessions.events`, and they are used differently:

```ts
// Awaited once: opens the live stream
const stream = await client.beta.sessions.events.stream(session.id)

// Iterated with for await: yields the full history
for await (const event of client.beta.sessions.events.list(session.id)) {
  if (!event.processed_at) continue // queued; the stream sends it once processed
  console.log(event.id, event.type)
}
```

Both take the session's ID. The app opens the stream, reads the history, and then consumes `stream`, comparing event IDs so that an event present in both places is handled once.